**How many CA certificates one tunnel can hold**

Adaeze is planning a certificate authority (CA) change at a logistics startup. Her draft registers the old CA, the new CA and a spare third one on the same MCP tunnel, all active together.

The plan exceeds the limit: a tunnel holds at most two non-archived certificates. The limit comes with Create Tunnel Certificate on the Claude Admin API, `POST /v1/organizations/tunnels/{tunnel_id}/certificates`, the beta endpoint (header `anthropic-beta: mcp-tunnels-2026-05-19`) that registers a public CA certificate for a tunnel.

A non-archived certificate is one whose `archived_at` field is `null`. Adaeze can therefore hold the old and new CA together, each sent in its own request because `ca_certificate_pem` takes exactly one certificate, and she drops the spare.

The endpoint is deprecated and will be removed after a migration window; new integrations should use `/v1/tunnels` on the Claude API.